Days 0, +4, +11 and +21, with word limits of 120, 60, 80 and 40, form a three-week schedule for approaching a cold prospect. The opener explains why this prospect and why now, and makes one small ask. The second note shows a similar customer's result with a specific number. The third gives something useful without requesting anything. The last announces that the sender will stop while leaving the door open. This four-message plan is the cold outreach pattern in outreach-composer, one of the skills in Anthropic's Small Business plugin.